**Someone told me Anthropic's survey found most companies already have agents running across several teams. Does the 2026 report back that up?**

It doesn't; two figures seem to have been merged. The late-2025 survey by Anthropic and the research firm Material, published in The 2026 State of AI Agents Report, found that 57% of organizations deployed AI agents for multi-stage workflows. That is the majority figure. Only 16% had progressed to cross-functional processes spanning multiple teams, and that 16% is included within the 57%, not added to it. More than half had reached multi-stage work, while agents operating across several teams were still a minority practice at the time of the survey.